**Week-ahead meeting prep with Claude Cowork and the Productivity plugin**

Claude Academy's "Prep call look-ahead" use case addresses a common planning job: getting an agenda and background context ready for every meeting on next week's calendar. It runs in Claude Cowork and is listed as taking about 10 minutes.

The suggested starting point is the Productivity plugin. This plugin bundles skills for inbox sweeps, daily rundowns, meeting prep and decision logs. Among them are `/start` and other personal-planning skills, which come already structured to walk a calendar and collect context for each event.

Two of the plugin's skills divide the week-ahead work:

- `/start` goes through next week's calendar and writes a context-and-agenda brief for each meeting.
- `/task-management` keeps track of the prep tasks that fall out of the week-ahead briefing, along with the owner of each task.

The first skill produces the material that a person reads before the week begins. The second follows the work that the material reveals. Someone who asks "what do I need to know before each meeting?" wants `/start`, and someone who asks "who is doing which piece of prep?" wants `/task-management`.

Installing the plugin is not a requirement. In some organizations an admin manages plugins, and the Productivity plugin may not be available yet. In that case the user skips the plugin step and gives Claude a written week-ahead prompt, which works without the plugin.